Hosts before the install, and the certificate authority (CA) only if nothing else uses it: that is the rule when the old install of an MCP tunnel in Claude Enterprise must go before its replacement is set up. Clear away the old install's added hosts, then take the install out under its own name and directory, at which point an Owner handles the revocation. This sequence is the early removal of the first install in a certificate option change.